# Code review: a Linux setup script that installs Claude Code

**Submitted script**

```bash
curl -fsSL https://claude.ai/install.sh | bash > install.log
claude --version
```

**Comment on line 1.** Redirecting the installer's output to `install.log` is the "no terminal" case, in which the Claude Code installer leaves PATH unchanged. PATH is the list of directories the shell searches for programs. Removing the redirect doesn't cover every place this script might run, because the installer also skips the PATH update in a container build, inside WSL, in CI (the `CI` environment variable is `true` or `1`), and when a different `claude` remains in PATH after the install.

**Comment on developer machines.** On macOS or Linux, PATH also stays unchanged for teammates whose shell isn't Zsh, Bash or fish, and for those whose startup file, such as `~/.zshrc`, is a symlink.

**Comment on line 2.** This line fails with `command not found` unless `claude` is already reachable through PATH. Let the script handle PATH itself. Setting `CLAUDE_CODE_INSTALL_SKIP_PATH` to `1` opts out of the installer's PATH update, which makes that intent explicit.

**Suggested revision**

```bash
export CLAUDE_CODE_INSTALL_SKIP_PATH=1
curl -fsSL https://claude.ai/install.sh | bash > install.log
ls -la ~/.local/bin/claude
export PATH="$HOME/.local/bin:$PATH"
which -a claude
claude --version
```

**Reading the output.** A symlink into `~/.local/share/claude/versions/` from the `ls` line confirms the native install, and `No such file or directory` shows there is none. If the file exists while `which -a claude` lists neither it nor `~/.local/share/claude/bin/claude`, verify the PATH.